**Keeping a killed subprocess from passing a request**

If a helper program dies inside a request hook (`request`) and the script still ends with exit 0, Claude Code's self-hosted Agent Proxy passes the request. Pipelines hide such failures, since `sh` reports the final command's status only, so leave them out. Reads and commands each get `|| exit 1`, which yields a 503. For `grep`, status 1 alone means nothing matched:

```sh
grep -q 'blocked-term'
case $? in
  0) exit 2 ;;
  1) exit 0 ;;
  *) exit 1 ;;
esac
```

The name for this practice is failing closed.